**If my Microsoft Foundry deployment has a custom name that Claude Code doesn't recognize, it plays safe and assumes 200K of context, doesn't it?**

Only on older versions. Before v2.1.323, Claude Code assumed a 200K context window for a deployment name it couldn't match to a model. From v2.1.323 on, the default assumption for an unmatched name is 1M.

What you should do depends on your version. On v2.1.323 or later, set the real window if your deployed model accepts less than 1M. On an earlier version, append `[1m]` to the name in your model variables, such as `ANTHROPIC_DEFAULT_OPUS_MODEL`, if the model accepts 1M.

You can also make the name matchable: name the deployment with its model ID, such as `claude-opus-4-8`, or map the model to the deployment name with `modelOverrides` in `settings.json`.